**User sessions that don't start without a GitHub connection**

When someone who hasn't connected GitHub creates a user session with a repository, that session may not start on a Claude Code self-hosted runner. The connection has to be the creator's own, so every person who creates such sessions needs to set one up. The requirement applies on runners that have Anthropic handle clones, fetches, and pushes, which is the job of the Anthropic git proxy, or Anthropic-managed git. Self-hosted environments are available as a public beta on Team and Enterprise plans.